**Q: Once the restrictions in my non-promptable Claude offering are built, what upkeep do they need?**

On Claude Platform, five practices keep those limits (the product-enforced restrictions on what end customers can send or see) working:

1. **Screen requests and replies** with a lightweight model, and decline anything outside the task.
2. **Check for workarounds**, meaning other ways to reach Claude that skip the limit.
3. **Test the limit** by trying to break it before launch and again when the model, the prompt, or a feature changes, and record the results.
4. **Monitor the limit** for replies that go past it, and throttle or block people who repeatedly try to get around it.
5. **Fix gaps in the limit.** If a gap can't be fixed promptly, treat the offering as promptable.